Tomasz audits the books of a token project. Reading a discrepancy report, he notices that a token priced at a fraction of a cent, which he can see in the wallet on DeBank, appears nowhere in the tables, not even as untracked.

The omission is deliberate. The report came from the tres-asset-balance-validation skill in the TRES Finance plugin for Claude Code, which validates TRES Finance wallet balances against DeBank. When it fetches DeBank data, the skill applies a fiat-value filter: any token where `price < 0.01` is discarded. Such tokens are excluded from all matching, display and reporting.

The condition tests the token's `price`, so a large quantity of a very cheap token is dropped just as a small quantity is. A token priced at exactly 0.01 or above passes the filter. Tomasz should read the report as silent about anything below that threshold.